Empty parentheses are all that the client constructor receives in the Python, TypeScript, C# and Go programs of the Claude API quickstart. That works because an Anthropic SDK finds credentials on its own: those from signing in with the `ant` CLI apply automatically, except when `ANTHROPIC_API_KEY` is set, a variable the SDK also reads without extra code. The argument-free calls are `anthropic.NewClient()` for Go, `new Anthropic()` for TypeScript, `new AnthropicClient()` for C# and `anthropic.Anthropic()` for Python.